**The Ivo Plugin for Claude**

Ivo is one of the plugins listed in the Claude marketplace. It connects Claude to Ivo, where a user's contracts are kept in contract rooms, and it lets the user work with those contracts by asking Claude. The listing summarizes its purpose in one sentence: "Explore your contracts, ask questions with supporting evidence, and build renewal calendars with Ivo."

Much of that work is reading and comparison. A user can put a question about a contract to Claude, compare terms, or retrieve data that has been extracted from contracts. Retrieved data comes with supporting quotes, which are the evidence behind it.

Renewals have a skill of their own. The plugin includes one named renewal-calendar, and its job is to build renewal calendars.

The marketplace listing also names the tools that the plugin provides to Claude. There are four:

- GetRoomRows
- GetRooms
- PollPromise
- QueryRepository

The listing therefore describes the Ivo plugin at three levels. The first is the set of tasks, which includes exploring contracts, asking questions, comparing terms and retrieving extracted data with quotes. The second is the named skill, renewal-calendar. The third is the set of four tools, two of which, GetRooms and GetRoomRows, carry the word "room" in their names, the term Ivo uses for contract rooms.